Promptfoo is an open-source LLM evaluation toolkit that automates prompt testing across multiple configurations. The Claude Cookbook guide "Classification with Claude" uses it to take evaluation beyond the Jupyter notebook. Its Promptfoo setup tests all three prompt approaches for classifying insurance support tickets: Simple, RAG (retrieval-augmented generation, with similar labeled tickets as examples), and RAG w/ CoT (the same plus chain-of-thought reasoning before the label).